# Self-check: sorting things into agent, environment, session and events

Claude Managed Agents (beta) organizes everything under four concepts: agent, environment, session and events. Assign each item to one of them, then compare your choices with the answers.

**Items**

1. A system prompt telling the model to write well-documented code.
2. The choice to run work on your own infrastructure.
3. A tool result passed between your application and the agent.
4. A live run that is carrying out one specific task.
5. The list of MCP servers and skills.
6. A status update.
7. The choice of an Anthropic-managed cloud sandbox.

**Answers**

- **Items 1 and 5 belong to the agent.** An agent comprises the model, the system prompt, tools, MCP servers and skills.
- **Items 2 and 7 belong to the environment.** An environment configures where sessions run, and it offers two options: a cloud sandbox that Anthropic manages, or a self-hosted sandbox on infrastructure you operate.
- **Item 4 is a session.** A session is an instance of an agent running inside an environment, where it performs a particular task and generates outputs.
- **Items 3 and 6 are events.** Events are the messages that your application and the agent exchange. User turns, tool results and status updates are all examples.

**Ordering question**

Arrange these steps into the basic workflow: stream responses, create an agent, start a session, set up an environment.

The order is to create the agent, set up the environment, start the session, and then stream the agent's responses. The session comes third, which fits its definition as an agent running within an environment.